A federation rule for a Helm-installed Claude Platform MCP tunnel (research preview) must name the right Kubernetes identity as its subject. Since Helm's `fullname` convention produces that identity's name, a release called anything other than `mcp-tunnel` should be checked first:

```bash
helm template <release> ... | grep -A2 'kind: ServiceAccount'
```

The cluster's OIDC issuer also has to be registered for Workload Identity Federation. The rule takes scope `workspace:manage_tunnels` and audience `api.anthropic.com`. For release `mcp-tunnel` in namespace `mcp-tunnel`, its subject is `system:serviceaccount:mcp-tunnel:mcp-tunnel-setup`, which points at the setup ServiceAccount `mcp-tunnel-setup`.